Moving from asking Claude questions to handing it whole tasks was a transition Anthropic first credited to Claude Code among developers. On April 9, 2026, Anthropic said the same pattern was appearing beyond developers, across entire organizations. Its evidence was where usage came from: non-engineering teams accounted for the vast majority of activity in Claude Cowork, the product in which it observed this wider shift.